An automation engineer maintaining a knowledge base for Zoom Virtual Agent wants to start a synchronization from a scheduled job and then look that synchronization up afterward. The Zoom plugin's Virtual Agent reference lists two Knowledge Management operations in the Zoom Virtual Agent API for this:

```
POST /km/kbs/{kbId}/sync            # Create sync request, CreateSyncRequest
GET  /km/kbs/{kbId}/sync/{syncId}   # Get sync, GetSync
```

The POST call, operation ID `CreateSyncRequest`, creates a sync request for the knowledge base named by `{kbId}`. The GET call, operation ID `GetSync`, gets one sync, and its path carries an additional `{syncId}` to identify which. Both are relative to `https://api.zoom.us/v2`. Since scopes in this API are set per operation, the engineer checks the API Hub page for each call before implementing the job.